Safety Cases and Safety Notices, as returned by the beta Safety Cases API, never contain the prompt or the response of a message. A Console Admin API key with the `read:compliance_review_cases` scope can list and read them, but it will not find the message text in either kind of record. On Claude Platform, reading a flagged message through the API takes an extra step, which is getting an access token.